Two rules about reuse pull in different directions when a Claude application retries refusals through SDK middleware. Within a conversation, the record of which model answered should travel with every request. Between clients, that record should never be shared. Breaking the second rule shows up as an SDK error saying an index is out of bounds, which means the record was also used by a middleware with a longer fallback list. The record in question is the state object of client-side fallback (beta), and the fix is a separate state per client.